**`GET /users?page_size=300`**

`GET /users?page_size=300` is the paginated list call that the Zoom plugin's rate-limiting guide, in Anthropic's knowledge-work-plugins repository, recommends for fetching Zoom users in bulk. It costs one API call per page of results. The pattern it replaces loops over user IDs and requests each user separately, which costs N API calls for N users.

```javascript
// DON'T: Fetch users one by one (N API calls)
for (const id of userIds) {
  const user = await zoom.request('GET', `/users/${id}`);
}

// DO: Fetch in bulk (1 API call per page)
const allUsers = await zoom.request('GET', '/users?page_size=300');
```